A team that wants to ask @Claude in a channel about a deal, a customer account, a contact or an open case needs Claude to see its CRM data. In Claude Tag, the feature for this is the Salesforce connector, which exposes opportunities, accounts, contacts and cases for reading wherever it is switched on. If the team also wants Claude to change records, an admin has to grant write permission, because updates are not possible otherwise.